An API that returns HTML rather than JSON, in a Next.js app built on the Zoom Video SDK UI Toolkit, calls for a look at the basePath in the fetch URL. That advice comes from the Zoom plugin's `ui-toolkit/web` skill. For an app deployed under a subpath, the fetch should include the full path, and `next.config.ts` should give that same path, such as `"/your-app-path"`, to two settings: `basePath` and `assetPrefix`.

```typescript
fetch('/your-app-path/api/token', { ... })
```